Two calls, one answer: when Claude requests `web_fetch` on `https://example.com/article` (ID `srvtoolu_01HxbWnMRmbWyMfUtJKC45rA`) along with a user-defined `run_command` for `uname -a`, the developer replies only to the command:

```json
{
  "role": "user",
  "content": [
    {
      "type": "tool_result",
      "tool_use_id": "toolu_01PjgRJLbXrXEMZwDNYLnBqk",
      "content": "Linux demo-host 6.8.0-52-generic x86_64 GNU/Linux"
    }
  ]
}
```

Nothing besides `tool_result` blocks may appear in this message, and each client `tool_use` block needs its own. The fetch is run by the Claude API, so it takes no reply. The response being answered is a mixed server and client tool turn, which ends with `stop_reason: "tool_use"`.